An attorney and a tenant may want different summaries of the same sublease, one full of technical terms and close to the details, the other brief, plain and high-level. Both can come from one Claude model, such as Claude Opus 5.6 on the Claude API. Verbosity, the amount of specialist vocabulary, and the level of the summary all respond to changes in a single place, which is the wording of the prompt.